**Primary Owner role in enabling HIPAA**

The Primary Owner is the only person in a Claude Enterprise organization who can accept the Business Associate Agreement (BAA) and enable HIPAA. Other Owners and Admins can't complete the flow on the organization's behalf. An admin who is not the Primary Owner should ask the Primary Owner to sign in and complete enablement.